**Q: Federation rules for one issuer only. Server-side filter, or do I fetch everything?**

There is a server-side filter. The Claude API's List Federation Rules endpoint takes an optional string query parameter, `issuer_id`, which restricts the results to rules that reference that federation issuer.

```bash
curl "https://api.anthropic.com/v1/organizations/federation_rules?issuer_id=$ISSUER_ID" \
    -H "Authorization: Bearer $TOKEN"
```

`$ISSUER_ID` holds the issuer's ID, and `$TOKEN` must be an `org:admin`-scoped OAuth access token rather than an Admin API key. Archived rules stay excluded unless you also pass `include_archived=true`, so add that parameter if you want archived rules for the issuer too.